A lawyer who wants an initial trademark screen, covering knockout and similar marks, can get that first pass from `/ip-legal:clearance`. For freedom-to-operate questions, the matching tool is `/ip-legal:fto-triage`, which only triages and does not deliver a freedom-to-operate opinion. Both belong to ip-legal, the intellectual property plugin in Anthropic's Claude for Legal repository (anthropics/claude-for-legal), whose plugin outputs are meant for a lawyer to review and verify.